The `config` field is one of two required top-level fields in a request to `POST /aiservices/scribe/transcribe`, the synchronous endpoint of Zoom AI Services Scribe. The Zoom plugin's Scribe API reference, part of Anthropic's knowledge-work-plugins repository, lists seven common fields inside it:

```
language
word_time_offsets
channel_separation
timestamps
output_format
profanity_filter
diarization
```

The reference labels these as common config fields, and the other required top-level field is `file`.